**Q: I've just started using the Zoom plugin for Claude. Does it have anything for when a Contact Center integration stops working?**

It does. The Zoom plugin is a partner-built Claude plugin in the GitHub repository anthropics/knowledge-work-plugins, and its Contact Center skill contains a troubleshooting guide titled "Common Drift and Breaks". The guide is organized by symptom, and each entry gives likely causes followed by numbered checks. Five symptoms are covered: engagement context that is missing, Campaign SDK methods that throw, a native service that does not respond, a rejoin flow that fails, and behavior that changes after a release. The file is at `partner-built/zoom-plugin/skills/contact-center/troubleshooting/common-drift-and-breaks.md`.